# Decision Guide: Which Workflow Limits to Tune in Claude Code

Claude Code dynamic workflows, scripts that run many subagents at once, come with three adjustable defaults and two caps to plan around.

| Control | Default | Adjustment |
| :- | :- | :- |
| `CLAUDE_CODE_WORKFLOW_MAX_CONCURRENT_AGENTS` | Up to 16 agents | 1 to 256, on v2.1.269 or later |
| `subagentPromptCacheTtl` | Five minutes | `1h` |
| `CLAUDE_CODE_WORKFLOW_PREFIX_STAGGER_MS` | `5000` | Milliseconds, with `0` disabling the hold |

**Do you need more or fewer agents running simultaneously?** Change the concurrency limit. The default of 16 bounds local resource use, and it drops when Claude Code has fewer CPUs available, including in a CPU-limited container.

**Should agents' cached prompt prefixes last beyond five minutes?** Set `subagentPromptCacheTtl` to `1h`. Workflow agents' requests are outside the main conversation's cache TTL (time to live) bucket, so five minutes is the default even on a Claude subscription. Weigh the longer lifetime against cost, as the API charges a higher rate for 1-hour cache writes.

**Must every matching agent start immediately?** Set the stagger to `0`. By default, when a fan-out launches several agents with the same tools-and-system-prompt prefix, only the first goes ahead. The rest wait until its response begins, for at most 5 seconds, and are released as a group so that they read the cached prefix. The hold exists to keep each agent from processing that prefix uncached.

**Is the workload very large?** Size it against two caps. A single `parallel()` call (a set of tasks run at the same time) or `pipeline()` call (one agent per list item) accepts at most 4,096 items, and a longer list produces an error instead of being silently truncated. A run may make 1,000 `agent()` calls, a guard against runaway loops. A 3,000-file list fits the first cap, but spawning one agent per file does not fit the second.